**Decision Guide: Finding an Order or Product Tool in Commerce Layer Metrics**

Commerce Layer Metrics, a Claude marketplace plugin, supplies an MCP server whose tools interact with the Commerce Layer Metrics API. The marketplace listing gives tool names without individual descriptions, so this guide matches questions to tools by name.

**Is the question about recent orders?** Two tools begin with "latest". They are `latest-archived-orders` and `latest-placed-orders-from-customers-with-specific-email-domains`.

**Is it about orders tied to a promotion?** The matching name is `orders-associated-with-a-specific-promotion`.

**Does it ask for orders by bundle, currency or day?** The server has `orders-by-bundle`, `orders-by-currency` and `orders-by-day`.

**Does it concern what sells, or what sells together?** The product-focused tools include `best-selling-products-by-market` and `frequently-bought-together-products`. A tool named `fbt` appears as a separate entry.

**Does it start from one particular product?** The candidates are `customers_that_bought_a_specific_product`, which is the only listed name written with underscores, and `last-carts-with-a-specific-product-from-a-specific-market`.

**Is it about how many products an order contains?** The name `number-of-products-per-order-by-country` covers that count by country.

**Does no specific name fit?** The server also has four general tool types: breakdown, date-breakdown, search and stats. For orders these are `orders-breakdown`, `orders-date-breakdown`, `orders-search` and `orders-stats`. The same four types exist for the other two resources, carts and returns, so a question about cart history or return history has an equivalent set of four tools.